# Troubleshooting: the EFS eligibility list won't download

**Applies to:** platforms on Claude Platform that offer Enterprise Frontier Safeguards (EFS) to their customers. The eligibility list is the versioned list that a platform matches its customers against before marking them as eligible.

**Symptom:** the request for the newest list version returns a 404 error, or it returns a `data` list with nothing in it.

**Before anything else,** update to the latest version of the client SDK or the `ant` CLI. The samples for the eligibility list and for marking customers need it.

**Rule out the expected case.** If your customers apply to Anthropic directly, you don't receive the list and you don't mark customers. A 404 on the newest list version is then normal, and so is a 403 on a request that marks a customer. Neither needs a fix.

**Otherwise, check these points:**

1. The credential that made the request must not come from your internal organization.
2. Your organization must be approved to offer EFS.
3. Your organization must have accepted the EFS terms. Approval and accepted terms are both required for the download.

If the 404 persists or the list is empty after these checks, take it to your Anthropic account team.

**Don't look for a workaround in the Claude Console.** It has no download for the eligibility list, which is fetched with the API. A platform that can't use the API asks its account team for the list and for each new version. Every version arrives as a CSV file along with that version's ID.

**A different problem:** a 404 while downloading the list's file, or a 400, 429, or 503 on a list or marking request, is handled by following the instructions for downloading the list with the API or for marking each eligible end customer.